**Q: I just took over as an administrator for Claude for Government and I'm still finding my way around. Is there any built-in help I can simply put questions to?**

There is: **Ask Claude**. Claude for Government release 2026.12.07.1 added it to the Admin Console as a place where administrators can ask Claude about settings, members, usage, and credits. You could ask about a setting that you don't recognize, for example, or about your credits. If the matter needs support, Ask Claude can also draft a support case for you.